**Script review: replacing the sample server API key on Docker Compose**

A developer upgrading self-hosted Claude Managed Agents from 0.17.0 submitted this draft for retiring the publicly known sample key:

```bash
openssl rand -hex 32
# paste into the new .env as CMA_SERVER__API_KEY
docker compose up -d
docker compose logs --no-color > incident.log
```

**Review comments**

1. *Nothing is stopped.* The key is replaced on the running release with no session running. Stop clients and your own workers, then wait 1 minute longer than `CMA_SANDBOX_MAX_IDLE` in the running release's `.env` (2 minutes by default) so that sandboxes save their memory store files.
2. *The terminal isn't prepared.* Without the `unset` below, Compose passes those values to the server, which uses them for model calls. A stack with extra Compose files needs every file in `COMPOSE_FILE`, including `docker-compose.yml` and any `docker-compose.override.yml`. Export a custom project name as `COMPOSE_PROJECT_NAME`.
3. *One `.env` is missing.* The key goes in both the old and the new file.
4. *The logs come too late.* The restart erases them, and you need them to check for misuse.

Revised, run from the running release's Compose directory (the new one after an upgrade):

```bash
unset ANTHROPIC_BASE_URL ANTHROPIC_API_KEY ANTHROPIC_AUTH_TOKEN
export COMPOSE_FILE=docker-compose.yml:docker-compose.egress.yml
openssl rand -hex 32
# set CMA_SERVER__API_KEY in the old and the new .env
docker compose logs --no-color > incident.log
docker compose up -d
```

Afterward, give clients the key and start them and your workers; any client still sending the sample gets `401`. Revoke environment keys that you don't recognize, and check agents and vault credentials for changes.